The prompt for a startup-naming tool on the Claude API asks for "at least 5" name ideas. Replies with exactly five ideas keep failing, and the cause is in the Python scoring code:

```python
passed = len(names) > 5    # drift: rejects exactly 5
passed = len(names) >= 5   # matches "at least 5"
```

This is a failure of prompt-grader agreement in the eval: the grader, which turns an output into a score, rewards something other than what the prompt requests. Such drift penalises models that follow instructions, since five names satisfy the wording.

A second common form is easier to miss. If the tool also asks for a memorability rating with an explanation, and the grader checks only the number, the explanation that the prompt demanded earns nothing. The developer reads the prompt and the grader side by side and makes each requirement match its check.